Safety classifiers on Claude Haiku 5.5 can decline a request, which is new compared with Claude Haiku 4.5. The response then carries this stop reason:

```json
"stop_reason": "refusal"
```

Server-side fallback isn't available for Claude Haiku 5.5, so the client has to detect and handle the refusal itself. Prompts need a review as well: instructions that ask the model to write out its reasoning should be removed.